**A second Slack workspace arrives, an old one retires**

After acquiring a smaller brewery, Colm's company has a second Slack workspace whose staff want the same assistant. An events workspace from last year is also being wound down, and Colm plans to remove the assistant from it.

Both jobs live in one spot in Claude Tag, which runs Claude in Slack channels on Team and Enterprise plans. At `claude.ai/admin-settings/claude-tag`, Colm opens the **Channels** tab under **Claude's access** and selects **Slack**. On that page, **Connected workspaces** is where another workspace is paired and where one is disconnected. Pairing a workspace is something only an Owner of the Claude organization can do.

The removal needs care: disconnecting a workspace permanently deletes that workspace's Claude data. Colm confirms with the events team that they accept the loss before he disconnects it.